**Why some project files are missing or renamed after an import**

A file named `CLAUDE.md.txt` on the new device is an example of a project file that arrived under another name. Symbolic links and hidden files never arrive. A project's files stay behind altogether if its folder contains more than 10,000 files and folders, or isn't directly inside the **Projects** folder of the Claude files folder (`~/Claude/Projects` unless changed). If more than one folder there was chosen for the project, the first is the only one whose files come over. These rules govern the zip-file export in Claude Desktop on third-party (3P).